Carrying a manufacturing job through several steps, up to the point where a person must review it, is what Anthropic's multi-step manufacturing skills let Claude do, and other skills in the same set perform just one task. Six areas are covered: sales, quality, operations, supply chain, design and setup. Organizations can adapt the set to their own operations, since Anthropic describes it as a starting point, and on November 12, 2026 the company stated plans for more skills over time. These 17 skills ship in the Claude for Manufacturing plugin.